**What the Plugins API reports once allowing ends**

Allowing, the claude.ai action that lets a plugin version with a failed content scan be served, can come to an end. When a version is no longer allowed, the Claude Enterprise Plugins API goes by the version's newest completed scan and reports that verdict in `content_scan`. The consequence depends on the verdict. If the version is the served version, the one that members receive, and its `assessment` now reads `fail` or `unknown`, the plugin is withheld from members.